**Restarting a Compose stack with a fresh server key**

Getting rid of the sample server API key in self-hosted Claude Managed Agents on Docker Compose begins with halting clients and any workers you run. Sandboxes then need time to save memory store files: `CMA_SANDBOX_MAX_IDLE` from the running release's `.env` plus 1 minute, which defaults to 2 minutes. In the running release's Compose directory, run `docker compose logs --no-color > incident.log`, since logs vanish on restart, followed by `docker compose up -d`. Clients get the key before they and the workers resume. Ahead of that restart, both `.env` files, old and new, must carry the key as `CMA_SERVER__API_KEY`.